A freelance technology journalist wants to know how much searching an automated research helper will do on her behalf and how current its material is meant to be. She is looking at the `/research` slash command in the research-agent demo of Anthropic's claude-agent-sdk-demos GitHub repository.

The Parallel Research step of that command answers both questions. It tells Claude to spawn researcher subagents for each subtopic of the request. A subagent is a helper agent that takes on one part of the work, and the researchers run in parallel. Each researcher should conduct 3-7 web searches. The command also sets the focus of those searches: "authoritative, recent sources (2024-2025)". That year range is written into the command file, `research-agent/.claude/commands/research.md`.